The developer of a video-editing assistant forwards each chat message the moment it arrives. Users who type while an export runs and Claude is busy renaming clips often see no reply.

The export uses async tools on the Claude Messages API: the application answers the slow call with `status: "running"` and sends the outcome later. When a user interrupts a `wait` call (the call Claude makes when it has nothing else to do), Anthropic recommends appending text to the wait answer that asks Claude to reply. While Claude is calling other tools, no wait answer exists, so that text has no place to go, and Claude's reply often doesn't reach the application.

If the message can wait, keep it in the application. Send it once Claude calls only `wait` or ends its turn.